Once a Zoom Virtual Agent campaign is embedded in mobile WebView containers and its bridge handlers are in place, two tasks remain. URL governance for `_self`, `_blank` and `window.open` has to be applied consistently, and the release goes out with shared monitoring of engagement start/end metrics. The Zoom plugin, a partner-built Claude plugin in anthropics/knowledge-work-plugins, gives these as the final steps of its "Virtual Agent Campaign Web and Mobile Wrapper" typical flow.